**Q: If I put Zoom tokens in Redis, do I have to write my own job to clear out the expired ones?**

Not with the pattern in the Zoom Apps security guide from the partner-built Zoom plugin (`anthropics/knowledge-work-plugins`). Its example uses `ioredis` to save the JSON-stringified tokens under the key `zoom:tokens:${zoomUserId}` and passes `'EX', tokens.expires_in`, so the stored entry expires automatically along with the token.

```javascript
const Redis = require('ioredis');
const redis = new Redis(process.env.REDIS_URL);

async function storeTokens(zoomUserId, tokens) {
  await redis.set(
    `zoom:tokens:${zoomUserId}`,
    JSON.stringify(tokens),
    'EX', tokens.expires_in // Auto-expire with token
  );
}

async function getTokens(zoomUserId) {
  const data = await redis.get(`zoom:tokens:${zoomUserId}`);
  return data ? JSON.parse(data) : null;
}
```

When no entry exists for a user, `getTokens` returns `null`.